A university library's research-assistant agents call a model proxy that accepts only tokens from the campus OAuth server. The team's callback service produces a signed assertion, and a cron script currently swaps it for a token.

The self-hosted Claude Managed Agents server can perform that swap. With `inference.provider: gateway` and `inference.credentials.supplier: oauth_exchange`, add the optional `exchange` group, in which two settings are required for any exchange. `inference.credentials.exchange.token_url` is the OAuth token endpoint where the server trades the assertion for a token. `inference.credentials.exchange.grant_type` is the `grant_type` that the server sends, such as `urn:ietf:params:oauth:grant-type:jwt-bearer`.

```yaml
inference:
  credentials:
    supplier: oauth_exchange
    exchange:
      token_url: "https://auth.example.edu/oauth/token"
      grant_type: "urn:ietf:params:oauth:grant-type:jwt-bearer"
```

Neither has a default. The `assertion` settings for the callback remain required alongside them.